An ambiguity in the Model Context Protocol (MCP) specification should reach two people while there is still time to merge a fix: the author and the sponsor of the SEP (the MCP proposal) that it concerns. The recommended moment to start implementing a SEP is its acceptance, with no delay after that. Both expectations, starting at acceptance and reporting unclear wording in time, are placed on MCP SDK maintainers.